An insurance-quote comparison site is writing the runbook for a tool that grants Claude access to GitHub repositories from Slack. The author wants a short list of cases where the update can be blocked even with a valid key and a correct request.

The tool calls the Claude Tag API (beta, Claude Enterprise organizations only) to update a Claude Tag Bundle's write access and read-only lists. Two restrictions belong in the runbook:

1. **The organization has restricted changes.** Such organizations, which include ones that store data outside the US, can't add repositories. Swapping an `owner/*` entry for named repositories counts as adding.
2. **The Bundle changes only in claude.ai.** The API can't change some Bundles, and those are edited in claude.ai instead.

The first restriction depends on the organization, and the second on the individual Bundle.